**Q: My keyboard handler for Claude computer use drops any input field it doesn't recognize. Safe to keep that on `computer_toolset_20260801`?**

Not as it stands. The toolset's `key` member accepts an optional `repeat` field, a count from 1 to 100. If your handler discards it as unknown, a call with `repeat` set to 5 produces one key press where five were requested.

Update the handler to honor the count. In Python, with `press_once` standing for your existing key function:

```python
def handle_key(params):
    for _ in range(params.get("repeat", 1)):
        press_once(params)
```

Make this change together with the rest of your migration from `computer_20251124` or `computer_20250124`.